A language tutor teaches over Zoom and wants students to see the words as spoken next to their translation. The programmer building her Windows app needs the untranslated text too. In the Zoom Meeting SDK for Windows, `IClosedCaptionController::EnableReceiveSpokenLanguageContent(true)` enables receiving the original spoken-language content of live transcription, the automatic speech-to-text feature. The Zoom plugin's example calls it last in its start-up sequence, after setting the translation language, and reports any `SDKError` other than `SDKERR_SUCCESS`. The example's event listener has a callback, `onOriginalLanguageMsgReceived`, that is called when an original, untranslated message is received.

```cpp
// g_captionController is the IClosedCaptionController*
SDKError err = g_captionController->EnableReceiveSpokenLanguageContent(true);
if (err != SDKERR_SUCCESS) {
    std::cerr << "Failed to enable spoken language content: " << err << std::endl;
}
```